Undocumented API functionality, in the context of the Anthropic C# SDK, means the parts of the Claude API that are not documented or that the SDK does not yet support. The SDK's types are designed to make the documented API convenient to use from C#. Its reach is wider than those types, though, since it also supports working with these undocumented or not yet supported parts.